The model that decides whether a Claude Code `/goal` condition has been met is the configured small fast model, and it can be swapped for another. The swap cannot be confined to goal evaluation through this setting, though. The same choice changes what the `haiku` alias resolves to, and it moves session title generation and some other background tasks onto the new model. All of these follow from one setting, `ANTHROPIC_DEFAULT_HAIKU_MODEL`, which Claude Code consults wherever the small fast model is used.